**We let GKE upgrade itself on everything. Any reason to treat the cluster that runs self-hosted Claude Managed Agents differently?**

Yes, depending on the version. The sandbox pods rely on GKE's Agent Sandbox add-on, which requires GKE 1.35.2-gke.1269000 at a minimum. On any version before 1.36.3-gke.1767000, the install uses the add-on's `v1alpha1` API, and an automatic GKE upgrade can break your sandboxes.

Release 0.16.0 of self-hosted Claude Managed Agents calls for extra care. If that is the release you are installing, keep the cluster on GKE 1.35 and hold automatic upgrades. You can't undo a move afterward, because GKE can't take a cluster back to an earlier minor version.